Tiered participation in Model Context Protocol (MCP) groups, as described in SEP-2149 (created 2025-01-15, Final status), matches different engagement levels to different community needs. Observers can learn without commitment. Participants can contribute without the full responsibilities of a WG Member. WG Members take on accountability and get decision rights, a tier that applies primarily to Working Groups (WGs). Leads, who head WGs, and Facilitators, who head Interest Groups, provide operational continuity.